**`meeting.rtms_started` is required**

The `meeting.rtms_started` webhook is mandatory for an RTMS (Real-Time Media Streams) bot, and the RTMS bot example in the Zoom plugin, a partner-built Claude plugin in anthropics/knowledge-work-plugins, marks this point as critical: "RTMS requires a webhook. There is NO polling alternative." The event delivers the signaling and media WebSocket URLs. If it never arrives, the example treats RTMS as unavailable and has the bot abort.